The disk fills up while Claude workers review a photo-editing app's export code. One worker finishes a long investigation, the save fails, and the exception throws its answer away. Anthropic's orchestration mode example in Python keeps a journal, a local JSON file of subagent results for resuming runs, and treats file trouble as survivable. A failed write raises `OSError`, which is logged before the computed result is returned anyway:

```python
except OSError as error:
    print(f"[journal] write failed: {error}", file=sys.stderr)
return result
```

Reading is equally tolerant. A missing file, an unreadable one, or one holding invalid JSON counts as an empty journal:

```python
def _load_journal() -> dict:
    try:
        with open(JOURNAL_PATH) as file:
            return json.load(file) or {}
    except (OSError, json.JSONDecodeError):
        return {}
```

A first run therefore needs no file at all. A result whose write failed is used in the current run but is recomputed on a rerun.